# Worked example: which pages open without a question

An administrator runs Claude Desktop on third-party (3P) 20.3155.0 or later and sets the egress allowlist `allowedEgressHosts` to:

```json
[
  { "host": "*", "tools": ["WebFetch"] },
  "docs.example.com"
]
```

The first entry opens public web pages to Web Fetch, the built-in tool that retrieves a URL. In the Claude tab it runs in the app's main process on the user's device. The model supplies only the URL, never headers, a body, or credentials, and requests carry the app's browser-style `User-Agent` with `Claude/<app version>`.

| Page in the Claude tab | Result |
| - | - |
| An address the user gave | Opens without a question |
| A page Web Search found | Opens without a question |
| A link from a page Claude already read on the same site | Opens without a question |
| A page on `docs.example.com` | Opens without a question in every mode, because another entry names the host |
| A site whose name the app finds leads to a private network address | Refused until its host is listed by name |
| `wiki`, a private IP address, or a name ending in `.internal`, `.local`, `.lan`, or `.intranet` | Refused, even if listed |

Any other public page depends on the session's permission mode. In Auto mode the safety classifier decides, and the user usually sees no question. In Skip all approvals, Claude opens it without asking. Every other mode has Claude ask first, and a scheduled run that nobody is attending goes on without the page.

If the administrator wants a question before every fetch, the setting is `WebFetch` set to `"ask"` in `builtinToolPolicy`.